# Decision guide: should your billing request include `offline_access`?

An app on Claude Platform OAuth (a Beta Service, possibly unsuitable for production use) that bills a customer's Claude organization for customer-directed Claude API requests has two valid `scope` values: `billing:attribution`, or `billing:attribution offline_access`. Sending `offline_access` without `billing:attribution` isn't allowed on a billing connection, and `org:billing_attribution` is deprecated, so neither belongs on the shortlist.

**Does work continue beyond one access token?** An access token lasts up to 1 hour. A refresh token, which gets new access tokens, is issued only when the customer approved `offline_access`. A nightly job that relies on refreshing therefore needs the longer value. With the shorter one, the token response has neither `refresh_token` nor `refresh_token_expires_in`.

**Are you expecting permanent access?** `offline_access` doesn't provide it. A refresh token lasts up to 1 year from the code exchange, however often you refresh. Track the seconds in `refresh_token_expires_in` (and `expires_in` for the access token) instead of hard-coding the general limits.

**Might you change your mind later?** If the customer approves a new request with different scopes for the same user profile and you exchange its code, the new connection replaces the earlier one. The earlier connection's tokens are revoked, its current access token included.

**Can you store rotating tokens reliably?** Sending a refresh token again more than 30 seconds after a refresh replaced it revokes the connection's tokens.

Three more events revoke a `billing:attribution` connection's tokens, whichever value you chose:

- You or the customer unlink.
- The workspace that the tokens run in is archived.
- You revoke one of the connection's tokens at the revocation endpoint.